The `registration_pending` procedure in the Claude Platform Plugins API also covers a stored upload whose skills members cannot use. That error code means the files were stored but the server did not finish registering the new version's skills with claude.ai, the step that makes them usable. An upload that failed in another way can leave registration incomplete too, and no field shows whether it finished. If your check finds the upload stored and members still cannot use the skills, follow that procedure, first ruling out the version's scan and the plugin's installation settings.